A developer making an online trivia night app has three needs: players should message each other, the quizmaster should be able to promote a helper or remove a troublemaker, and the app should send signals such as "next question" between participants.

Three interfaces in the Zoom Video SDK handle these, per the Zoom plugin's Windows guide in anthropics/knowledge-work-plugins. `IZoomVideoSDKChatHelper` has `sendChatToAll(message)` and `sendChatToUser(user, message)`. `IZoomVideoSDKUserHelper` has `removeUser(user)`, `makeHost(user)`, `makeManager(user)` and `changeName(user, name)`. `IZoomVideoSDKCmdChannel`, the command channel, has `sendCommand(user, cmd)` and `sendCommandToAll(cmd)`.

All three come from the root `IZoomVideoSDK` object through their getters:

```cpp
sdk->getChatHelper()->sendChatToAll(message);
sdk->getUserHelper()->makeManager(user);
sdk->getCmdChannel()->sendCommandToAll(cmd);
```